**Reach of a middleware-set `anthropic-workspace-id` header (Claude API PHP SDK)**

`anthropic-workspace-id` is the request header that names a workspace for an API key that isn't scoped to one. When a client middleware in the Claude API PHP SDK sets it, the header also reaches the tool runner and the Managed Agents methods. A middleware is a function that modifies outgoing requests, and the one for workspaces adds the header only when it is absent. A `workspaceID:` argument passed on an individual call still wins over the middleware's value.